A research supervisor who signs off on AI-drafted company previews worries that a stray figure will slip through with no citation. The S&P Global plugin's earnings-preview-single skill addresses this by telling Claude to run a completeness check before finalizing the report. Claude scans every number in the body and fixes four kinds of gap:

1. A number not wrapped in `<a href="#ref-N" class="data-ref">`, the link to its appendix row.
2. An appendix row whose Source & Derivation is a bare label such as "S&P Capital IQ" with no function call detail.
3. A calculated value whose formula lacks hyperlinked components.
4. A claim from Kensho Grounding search results that has no source URL.

The check does not replace the supervisor's review. The plugin's README says outputs are not guaranteed correct and should always be verified.